Suppose a Claude API application upgrades its main model to Claude Sonnet 5.6 but keeps Claude Sonnet 5.5 in the advisor role. The request fails with a 400 error, since that advisor isn't supported for the newer model. Choosing a supported advisor resolves it, for example by naming Claude Sonnet 5.6 as the advisor too. This restriction belongs to the advisor tool, which is in beta.